**Briefing: the Cowork Session Fixer plugin**

Cowork Session Fixer is a plugin listed in the Claude marketplace at claude.com/marketplace/plugins/cowork-session-fixer. It addresses a specific bug in Claude Cowork, the one that shows the message "RPC error: process with name already running".

**Method.** According to its marketplace listing, the plugin fixes the bug by detecting orphaned session processes and clearing them. An orphaned process, in general computing terms, is one left running after whatever started it has gone.

**Platforms.** The listing names two operating systems, stating that the plugin "Works on Windows and macOS."

**Contents.** Under the heading "What's included", the listing shows a skill called `fix-stuck-session`. That skill targets the same bug as the plugin as a whole, the "RPC error: process with name already running" failure in Claude Cowork. Its description says when the skill should be used, by quoting things that a user might report. Among them are:

- "process already running"
- "RPC error"
- "session won't load"

The first two phrases echo the wording of the error message, while the third describes a symptom without quoting the error.

**Adding it.** The listing page carries an "Add to Claude" link, which opens in a new tab.